**We gate our compaction code on `capabilities.compaction` from Claude's Models API. Is that check enough to know that thinking blocks stay valid afterward?**

It is not enough. That field, read with the compaction beta header (`compact-2026-09-04`), tells you whether a model supports on-demand compaction itself. It does not report the append-only form, the variant in which `thinking` blocks in the kept turns remain valid after compaction.

A model can therefore pass your gate without that form being available on your platform. To confirm the form, read the Availability section at `https://platform.claude.com/docs/en/build-with-claude/compaction-thinking-blocks`, which names its models and platforms. Supported models differ by platform, so check the exact pairing and treat an unlisted one as unavailable.